Each of `tools`, `mcp_servers`, and `skills` holds an array, and an agent update in Claude Managed Agents (beta) never merges into them. The array in the request fully replaces the stored array, so entries missing from it are gone afterward. An empty array clears the field entirely, and so does `null`, written `None` in Python. The following Python update leaves the agent with no tools:

```python
client.beta.agents.update(
    agent.id,
    version=agent.version,
    tools=None,
)
```